Take a scoring scheme for a Claude API agent that awards 1 point for finishing a task and deducts 1 point for every failed step. An agent that stumbles twice and then succeeds ends at -1, while one that never tries ends at 0. The deductions for attempting exceed the reward for success, so idleness ranks first. Partial credit and penalties in this eval need rebalancing until no degenerate policy, such as "do nothing", is optimal.